The digest skill of Anthropic's Enterprise Search plugin sets a standard for how much each digest item should say. It tells Claude to include enough context that the user can decide whether to dig deeper without clicking through to the original message, email or document. The digest, a daily or weekly summary of activity across connected tools, attributes entries in its template: an action item names the person, source and date, and a decision carries its context, source and date.